`allowedTools` in TypeScript, or `allowed_tools` in Python, is a Claude Agent SDK option that pre-approves the tools it lists. It is set on the options object passed to `query()`:

```typescript
const options = {
  allowedTools: ["Read", "Glob", "Grep"],
};
```

The option grants approval and does not act as a restriction. With the list above, `Read`, `Glob` and `Grep` are approved in advance, and tools outside the list stay available to the agent.